Better chat and programmatic model access are paid for in different ways at Anthropic. The improved chat experience on the web, desktop, and mobile is what a paid Claude subscription delivers. Access for applications and integrations runs through the Claude API, with keys from the Claude Console, and its billing stands apart from the subscription. Monthly API credits come with three of the plans: Max, Ultra, and Team.